**One badge for a customer's standing**

Claire builds an admin dashboard for a coding-practice site on the Claude API. She wants a single badge per learner showing their standing with Anthropic, and had started deriving it herself from the list of open limits.

The user profile's `enforcement_status` field already summarises open enforcement actions and any identity check under review. The first rule that applies sets it:

1. `banned` while any open action is a `ban`.
2. `pending` while a restriction that an identity check can clear is open, the end user has submitted that check, Anthropic's review has not ended, and no open action's `reason` is `account_compromise`.
3. `restricted` while any action is open.
4. `unrestricted` while none is.

A learner with both a ban and a restriction shows `banned`. The field is absent under the `user-profiles-2026-09-04` and earlier beta headers.